**Our eval harness retries failed cases and marks them passed if either try succeeds. OK for comparing Claude configs on cost?**

Turn that off first. Any auto-retry scoring that passes a case on either attempt should be disabled before you believe the result of an arm, meaning one of the configurations under comparison, in a cost-reduction eval. Under that rule, a case that failed once and then succeeded is scored the same as one that succeeded immediately. Disabling it is part of verifying an arm's wiring, along with recording the model id from the response rather than the config and confirming that usage fields are present per case. Results lacking those checks are not evidence.